**From an API key to a telemetry destination's workspaces**

With an API key in `$ANTHROPIC_API_KEY` and a telemetry destination ID (`tdst_...`) in `$DESTINATION_ID`, one shell command fetches that destination's workspace list directly from the Claude API:

```bash
curl https://api.anthropic.com/v1/organizations/telemetry_destinations/$DESTINATION_ID/workspaces \
    -H 'anthropic-version: 2026-10-21' \
    -H "Authorization: Bearer $ANTHROPIC_API_KEY"
```

Two headers go with it: the version `2026-10-21` and the key after the word `Bearer`. The GET operation being invoked is the beta endpoint List Telemetry Destination Workspaces.